**Crunching sales figures into an output file**

Given a set of sales figures, you want Claude to compute totals with a script and produce a file, and you'd like to avoid writing code that executes the script. The Claude API has a server tool, run on Anthropic's infrastructure, that executes Python and Bash in a sandboxed container for data analysis and file generation. It is the code execution tool. The bash tool differs here, because your own application has to run its commands.